Step 4 of the earnings-analysis skill's workflow, titled "Identify Key Themes from Call," belongs to the earnings-reviewer plugin in Anthropic's financial-services repository. It tells Claude to listen to or read the earnings call transcript and take note of five things. They are management's tone (confident, cautious or defensive), the topics emphasized (product launches, geographic trends, competition), the questions analysts ask, the guidance provided (raised, lowered, maintained or introduced), and any surprises or unexpected commentary. Analysts' questions are read as a sign of what investors are concerned about.